Anthropic's autonomy block for Claude Fable 5.1, the system prompt addition beginning "You are operating autonomously," comes with a trade-off. Its purpose is to stop the model from asking permission for work that was already requested and from ending its turn early. A side effect is possible: Claude Fable 5.1 can also become less likely to ask about a request that is ambiguous. Developers who adopt the block should check on their own tasks whether that exchange is acceptable.